**Claude Code started with defaults after a blank configuration file**

If Claude Code finds its configuration file blank and no `.backup` copy has any content, it launches with defaults for everything that file covers. Recovery means redoing the setup: re-add `user` and `local` scope MCP servers from your terminal with `claude mcp add`, and sign in once more should Claude Code prompt you. `.mcp.json` and the `settings.json` files are separate from this one. From v2.1.318, the situation is announced at startup as `Claude configuration file at <path> was empty and no backup holds anything: starting with defaults.`